**Q: Is there a Terraform resource for Developer API keys? I'd like them next to my workspaces in code.**

The organization resources of the Anthropic Terraform provider don't cover those. They call the Admin API, but only for part of it:

- workspaces and their members
- service accounts and federation rules
- encryption keys
- OpenTelemetry destinations

For the rest of the Admin API, you call it directly. Developer API keys fall in that group, along with invites and usage reports. In practice, Terraform can create the workspace through `anthropic_workspace` while your key handling goes through direct Admin API calls outside Terraform.

The two still interact at teardown: destroying an `anthropic_workspace` permanently archives the Developer API keys in it.